**Q: I copied `baseURL` from our TypeScript service into a PHP port that calls Claude on Bedrock with a bearer token. The reviewer says the casing is wrong. Who's right?**

Your reviewer is. In PHP the option is `baseUrl`; `baseURL` with a capitalized URL belongs to TypeScript. When the standard Anthropic SDK client talks to Amazon Bedrock's `bedrock-mantle` endpoint, each language spells the base URL setting its own way:

- Python and Ruby: `base_url`
- TypeScript: `baseURL`
- PHP: `baseUrl`
- C#: `BaseUrl`
- Go: `option.WithBaseURL()`
- Java: `.baseUrl()`
- Rust: `.base_url()`

The value is identical everywhere: `https://bedrock-mantle.{region}.api.aws/anthropic`, with `{region}` replaced by an AWS region such as `us-east-1`. Keep in mind that this standard-client route accepts bearer tokens only; AWS SigV4 signing in PHP requires `MantleClient`.